An apartment building's intercom passes each visitor's words to the Claude API along with three tools: unlock the door, ring the tenant, or play a refusal message. Every buzz has to end in one action. The developer currently resends the request whenever a reply contains two actions or only text.

The request itself can guarantee this. Parallel tool use, where a response carries several tool calls, is on by default, and the `tool_choice` object controls it. With its type set to `any` or `tool` and `disable_parallel_tool_use` set to `true` in that same object, Claude calls exactly one tool:

```json
{"type": "any", "disable_parallel_tool_use": true}
```

Check the model first. Claude Opus 5 supports forced tool use, but models without it reject the `any` and `tool` types with a 400 error. Those models can be limited to at most one call through type `auto`.